**`reject_unrestricted_paths`**

`reject_unrestricted_paths` is found in `lib/tools/_deprecations.py` in the Anthropic Python SDK, and it raises `TypeError`. It raises because neither behaviour the retired flag used to choose between exists any more, and its message says what to pass instead. The SDK's CLAUDE.md contributor guide uses it as the example of a narrow exception: raising instead of warning is right only when the old behaviour can't be honoured at all.